**Auto in the built-in browser and in Claude in Chrome**

Auto changed in two places in Claude Desktop v19.28495.1 (2026-12-15), for third-party (3P) deployments. In the built-in browser, Claude began to open most new sites without asking, while still asking about banks and high-risk sites. In Claude in Chrome, where the claude.ai Admin Console manages Claude Desktop, tasks in Auto began to use most sites without asking. There, Auto's safety check judges what Claude does on the site.